A repository may already contain a wrapper that launches the eval and stores transcripts, `model`, `usage` and grades case by case. Those are exactly the fields that hill-climbing a Claude-powered app requires, so a second runner would duplicate working code. For this reason the order in `/claude-api hillclimb` is search first, build second: look through the codebase for an existing runner or wrapper, and use it if it persists those fields.